**Telling a coding agent to always write tests**

*My coding assistant on Claude Managed Agents needs a new standing instruction about tests. What is the Go call, and how do I confirm which revision I ended up with?*

Standing instructions live in the agent's system prompt, which `client.Beta.Agents.Update` in the Anthropic Go SDK changes. Give it the agent's ID, the version you currently hold, and the new `System` text:

```go
updatedAgent, err := client.Beta.Agents.Update(ctx, agent.ID, anthropic.BetaAgentUpdateParams{
    Version: anthropic.Int(agent.Version),
    System:  anthropic.String("You are a helpful coding agent. Always write tests."),
})
if err != nil {
    panic(err)
}
fmt.Printf("New version: %d\n", updatedAgent.Version)
```

The answer to your second question is `updatedAgent.Version`. Because agent versions are immutable, the changed prompt belongs to a newly created version, and that field on the returned object holds its number.